A grant-writing app shows users a banner reading "Reviewing draft N" while an agent's proposal is being checked. On the first pass the banner says "Reviewing draft 0," and users report it as a bug.

The number comes from `span.outcome_evaluation_start`, an event in Claude Managed Agents (beta). When a session has an outcome, meaning a task plus a rubric, a separate grader scores each iteration of the work. This event appears on the session event stream when the grader begins scoring an iteration. It carries `outcome_id`, which identifies the outcome, and `iteration`, which is 0-indexed.

The first grading pass therefore reports `iteration` 0, the second reports 1, and so on. The app should show the banner when `span.outcome_evaluation_start` arrives and display `iteration + 1` as the human-friendly draft number.